# Code review: upgrading web tool versions in a Claude Messages API request

**The change.** A pull request moves a `/v1/messages` integration to `web_search_20260209` and `web_fetch_20260209`, and adds the `tool_search` tool. The reviewer's comments cover eligibility for zero data retention (ZDR, meaning both Legacy ZDR and the beta Enterprise Frontier Safeguards EFS ZDR) and for HIPAA readiness.

**Comment 1: the new versions have a different default.** These versions and all later ones use dynamic filtering. That feature relies on code execution and is eligible for neither ZDR nor HIPAA readiness, so both tools now fall outside ZDR. Add this setting to each tool to turn dynamic filtering off:

```json
"allowed_callers": ["direct"]
```

**Comment 2: the fix restores different ratings.** Web search, which returns real-time results in the API response, regains both ZDR and HIPAA eligibility. Web fetch regains ZDR eligibility only, because it is not HIPAA eligible with or without the setting.

**Comment 3: publishers have their own policies.** Web fetch returns the fetched content in the API response, but the publisher of a fetched site might retain request data, such as the URL and request metadata, under its own policies.

**Comment 4: tool search is rated like web fetch.** Anthropic runs `tool_search` server-side. It searches the request's tool definitions in memory on each call and stores nothing after the response. It is ZDR eligible and not HIPAA eligible.

**Comment 5: a passing test proves nothing about eligibility.** Don't rely on the API to block an ineligible feature under ZDR or HIPAA readiness. Under ZDR, data handled by such a feature falls outside the arrangement and follows the feature's documented retention policy.

These ratings describe the Messages API, and for EFS ZDR they cover `api.anthropic.com` only.